**New to this. With the Resy plugin for Claude, I just describe the kind of dinner I want and it can show me what's open and book it, correct?**

Correct, according to Resy's listing on the Claude marketplace. The listing says you share what you're looking for, and you can then instantly browse top restaurants, check real-time availability, and secure a table in seconds. It names two occasions as examples: a last-minute dinner and a special night out. The speed claims, "instantly" and "in seconds," are the listing's own wording. Keep in mind the coverage it states as well, which is restaurant reservations across the United States.